The `amount` field (`Amount` in the C# and Go SDKs) lets you verify a Usage and Cost Analytics API cost report grouped by project and project tag, a label on a claude.ai project. This grouping is in beta for Claude Enterprise organizations with project tag access. Repeat the request without either group-by value, as in this Python call, and one row totals the range:

```python
client = anthropic.Anthropic()

rows = client.beta.organization.analytics.cost.list(
    starting_at="2026-11-01T00:00:00Z",
    ending_at="2026-12-01T00:00:00Z",
    limit=1000,
)
```

Summing `amount` over the grouped report's rows on all pages should give that total, with differences only from rounding in the last few decimal places.